Twenty lookups can run side by side in cheap worker threads, or one after another inside a single context billed at frontier prices. When the Claude Cookbook authors tried both with Managed Agents under one verification standard, the volume of reading came out almost equal; price per token and parallel versus serial execution set the two apart. The parallel arm is the orchestrator pattern (frontier planner, cheap readers), and the serial arm is its solo-frontier control. These results predate the notebook's move to the `multiagent_20261001` type.